**Safest model pick for a multi-cloud product?**

*Our customers deploy on AWS, Azure and Google, and I want desktop automation on a model that's out of beta everywhere.*

Six models qualify: Claude Opus 5.5, Claude Opus 5, Claude Opus 4.8, Claude Sonnet 5.5, Claude Sonnet 5 and Claude Haiku 5.5. For each of them, the computer use tool is available (not beta) through the Messages API on all listed platforms:

- Claude API
- Claude Models on Google Cloud, both Anthropic managed and Google managed
- Microsoft Foundry, both hosted on Anthropic and hosted on Azure
- Amazon Bedrock and Amazon Bedrock (bedrock-runtime)
- Claude Platform on AWS

Newer models have gaps. Claude Sonnet 5.6 isn't listed on Amazon Bedrock, and Claude Opus 5.6 isn't listed on Amazon Bedrock or Azure-hosted Foundry.